**Reading costs from the legacy Cost API**

The Usage and Cost API is Anthropic's legacy reporting interface for Claude Console organizations. It remains supported, although new integrations should use the Usage and Cost Analytics API, which is in beta. The cost half of the legacy API is the endpoint `/v1/organizations/cost_report`. It returns service-level breakdowns of spending on token usage, web search, and code execution.

Every amount is in US dollars, but it arrives as a decimal string in the lowest unit, cents. A client has to parse the string and divide by 100 to display dollars.

A time bucket is the fixed interval over which data is aggregated. The cost endpoint offers just one bucket width, the day (`1d`). Results can be grouped by workspace with `group_by[]=workspace_id` or by description with `group_by[]=description`, and one request can use both. Grouping by `description` adds parsed fields such as `model` and `inference_geo` to the response.

This cURL request retrieves January 2025 costs with both groupings:

```bash
curl "https://api.anthropic.com/v1/organizations/cost_report?\
starting_at=2025-01-01T00:00:00Z&\
ending_at=2025-01-31T00:00:00Z&\
group_by[]=workspace_id&\
group_by[]=description" \
  -H "anthropic-version: 2026-10-21" \
  -H "x-api-key: $ANTHROPIC_ADMIN_KEY"
```

The endpoint is part of the Admin API, which is why the example sends a Console Admin API key in `x-api-key`.

One category of spending is absent from the response. Priority Tier follows a different billing model, so its costs are excluded from the cost endpoint. An organization tracks that traffic in the usage endpoint, `/v1/organizations/usage_report/messages`, by filtering or grouping on `service_tier` and looking for the value `priority`.